Firefox has been a freelance translator's everyday browser for years. He wants Claude Cowork to look up terms on client websites and fill in a few project forms, and he assumes he must move to Chrome first.

He can keep Firefox. The built-in browser in Claude Cowork, which is part of the Claude Desktop app, doesn't rely on his own browser and works regardless of which one he normally uses. It has the same browsing capabilities as Claude in Chrome, the extension that lets Claude work inside a person's own Chrome browser. When his task involves a website, it opens in the side panel.

The built-in browser is rolling out gradually to Claude Desktop for macOS, Windows and Linux (beta) on Pro, Max and Team plans, and on Enterprise plans where an owner has enabled it.